A museum's exhibit-planning agent shows curators a running transcript. The developer's first version puts all summaries in one column and all ordinary text in another, and it saves summaries as direct quotes from the model.

Both choices need fixing for Claude Opus 5.6 (`claude-opus-5-6`). Once the `display` field of `thinking` is set, for example with `thinking = {"type": "adaptive", "display": "summarized"}` in Python, the interface should walk the Messages API response and render each `text` block and each non-empty `thinking` block in order. Short remarks between tool calls arrive as `text`, while longer progress updates arrive as summaries in `thinking` blocks, so the transcript draws on both types. Empty `thinking` blocks are skipped on screen, though they must still be sent back unchanged with tool results.

The saved quotes should be removed. Summaries aren't the model's original wording, so they are only for display.